**Catching wiring bugs before a full eval pass**

A full pass of a Claude API eval is an expensive way to discover that the harness is miswired. Most such bugs can be found in minutes beforehand with two end-to-end runs. One feeds in something that ought to land near 100%, such as the reference answers. The other feeds in something that ought to fail, such as a constant answer, the majority class or empty output. The first run is called the oracle and the second the null baseline.